App Management Type is a setting on a Zoom app's Basic Info page that decides how the app is managed. It has two values. Admin-managed suits company-wide bots, notifications and helpdesk use. User-managed suits personal bots and individual user tools, meaning user-specific apps. The Environment Setup guide for Team Chat in the Zoom plugin, part of Anthropic's knowledge-work-plugins repository, recommends Admin-managed for most chatbots.